**Five to ten questions, one fresh reader each**

A set of 5-10 realistic reader questions drives the test of a co-written document in environments that offer sub-agents, such as Claude Code. Every question goes to a sub-agent, called Reader Claude, that receives only the document's content and that question. The authoring Claude reports which answers were right and which were wrong, and the user does not need to take part in the testing. This is the sub-agent route through Reader Testing in doc-coauthoring, a skill from Anthropic's anthropics/skills repository.